**Q: My handler for Claude Managed Agents stream events has grown into a pile of `if`/`elseif`. Any tidier PHP idiom, and must I write a branch for every event kind?**

A `match` on `$event->type` works well, and you only need arms for the types you care about. Finish with `default => null`, which ignores every other event type the session stream delivers.

```php
foreach ($stream as $event) {
    match ($event->type) {
        'agent.message' => array_walk(
            $event->content,
            static fn($block) => $block->type === 'text' ? print($block->text) : null,
        ),
        'agent.tool_use' => print("\n[Using tool: {$event->name}]\n"),
        'session.error' => printf("\n[Error: %s]", $event->error?->message ?? 'unknown'),
        default => null,
    };
}
```

`$stream` comes from `$client->beta->sessions->events->streamStream()` in the PHP SDK. This `match` handles display only. A full loop also answers tool calls that are paused for approval and breaks on the status events that end the turn.